# Worked example: testing ZoomVideoSDKBot as host, as participant and with a password

A developer has compiled `ZoomVideoSDKBot`, the program in the Video SDK Linux session-join example of the partner-built Zoom plugin (Anthropic's knowledge-work-plugins repository), and wants to try each way of joining a session.

Working from the `bin` directory, she first extends the library path so that it includes the SDK libraries, then launches the bot with its three required arguments: a session name, a user name and a JWT, the signed token that the SDK needs for joining.

```bash
export LD_LIBRARY_PATH=$LD_LIBRARY_PATH:../lib/zoom_video_sdk
./ZoomVideoSDKBot "test-session" "Linux Bot" "$JWT_TOKEN"
```

Next she tests a password. The session password is optional and goes in fourth place, after the token.

```bash
./ZoomVideoSDKBot "test-session" "Bot" "$JWT_TOKEN" "password123"
```

The role tests need two different tokens, because the role is carried inside the JWT. A token with `role_type=1` joins as host, and one with `role_type=0` joins as participant.

```bash
./ZoomVideoSDKBot "host-session" "Host Bot" "$HOST_JWT_TOKEN"
./ZoomVideoSDKBot "join-session" "Participant Bot" "$PARTICIPANT_JWT_TOKEN"
```

Suppose the last command prints "Failed to join session". She goes through the four causes that the example lists: an invalid token, a session name that does not match the JWT's `tpc` claim, wrong SDK credentials, and an expired token. Inspecting the payload, she finds that `tpc` holds `host-session` while the command line says `join-session`. That is the mismatch case. Following the example's fix, which is to verify the payload and regenerate the token, she creates a new participant token for `join-session` and repeats the command.